# Worked Example: A GitHub Chat Interface for Claude, With and Without MCP

**The goal.** A developer is building a chat interface where users ask Claude about their GitHub data. A typical question is, "What open pull requests are there across all my repositories?" Answering it requires tools that can access GitHub's API.

**First approach: build the tools by hand.** GitHub covers repositories, pull requests, issues, projects, and much more. Supporting that range means creating a very large number of tools, and every tool needs two parts: a schema that defines it and a function that runs it. A partial list looks like this:

```
get_repos()
list_repos()
create_repos()
search_issues()
update_issue()
create_issue()
get_issue()
create_file()
```

All of these live on the developer's server, and the developer writes, tests, and maintains each one.

**Second approach: use Model Context Protocol (MCP).** MCP moves both the definition of tools and their execution off the developer's server and onto an MCP Server, a specialized server that wraps an outside service. The design changes as follows:

1. Someone else creates an MCP Server for GitHub that contains the necessary tools and functions.
2. The developer's server takes the role of MCP Client and connects to that GitHub MCP Server.
3. The developer's server continues to exchange messages with Claude, so it now talks both ways with Claude and with the MCP Server.
4. A tool such as `get_repos`, schema and function together, sits inside the MCP Server and makes the call to GitHub from there.

**The result.** The pull request question is served by tools the developer did not have to write. If the application later needs another service, the same MCP Client can connect to an additional MCP Server.